Basic Docs is a plugin listed on the Claude marketplace for filling out government forms with Claude. Its listing names the W-9, the I-9, USCIS forms such as the I-130 and the N-400, and the U.S. passport application, which carries the form number DS-11. According to the listing, Claude fills a form with what the person says and provides a link for checking, signing and downloading the PDF. The plugin is described as not legal advice, and it hands nothing in.